Reviewing her git log, a developer spots a `Co-Authored-By` trailer on a commit that Claude Code made. She searches her prompts and finds that she never asked for it.

The rule may have come from a system reminder. During a session, Claude Code adds context of its own to the conversation, alongside the messages she types. That added context includes:

- her CLAUDE.md files
- the instructions of her output style
- a note when a file Claude edited earlier has since changed on disk
- the commit and pull request attribution lines

The last item matches her trailer. If she wants different wording or none, the `attribution` setting changes or removes those lines. Whenever Claude follows a rule she didn't write, this added context is a place the rule may have come from.